**Q: Aren't verifier agents only useful for running tests on code?**

No. Anthropic's article "Building multi-agent systems: When and how to use them" lists four uses where verification subagents, agents dedicated to validating a main agent's work, are effective. Quality assurance covers running test suites, linting code and validating outputs against schemas. Compliance checking means verifying that documents meet policy requirements and checking outputs against rules. Output validation confirms that generated content meets specifications before delivery. Factual verification has a separate agent verify claims or citations in generated content.